**Exercise: trading cases against reps in a pass-rate eval**

This exercise uses plain Python to explore the noise in an eval that scores a Claude API application as pass or fail on each case. Let n be the number of cases and R the number of reps, meaning repeat runs per case. For a pass rate, the noise floor is approximately `1/sqrt(n·R)`.

```python
from math import sqrt

def noise_floor_points(n, reps):
    return 100 / sqrt(n * reps)

for n, reps in [(25, 2), (100, 2), (50, 4)]:
    print(n, reps, round(noise_floor_points(n, reps)))
```

**1. What do the first two rows print?** They print 14 and 7. An eval of 25 cases × 2 reps has a floor near ±14 points, and one of 100 cases × 2 reps has a floor near ±7.

**2. Why does the third row also print 7?** The approximation depends on the product n·R, which is 200 in both rows. Cases and reps are two knobs on one dial, and for that reason both are budgeted at the moment the case set is sized and not afterwards.

**3. A team with 25 × 2 would ship on a 10-point gain. Can the eval see it?** It cannot, because a ±14 floor exceeds the smallest improvement the team would act on.

**4. What can the team change, in order of cost?**
- Add reps, which cost least and go further in a paired design.
- Add cases.
- Move from the binary metric to a pairwise or continuous one.
- Iterate on only the discriminating cases, and finish with a confirmation run over the full set.

The formula is a rough estimate, and it applies to pass-rate metrics.